A theater ticketing company prototyped a season-programming assistant on the Claude API, with a line that tells producers what Claude is working on. Production will run on Google Cloud, and the engineer needs to know whether that line survives the move.

It can. The line comes from thinking titles, short status text streamed while Claude thinks. Titles have beta status on the Claude API, Amazon Bedrock, Claude Platform on AWS, Microsoft Foundry, and Claude Models on Google Cloud in both the Anthropic managed and Google managed forms. The Messages API request streams, sets `thinking.display` to `"titles"`, and sends the `thinking-display-titles-2026-12-01` beta.

One platform caveat exists: on Bedrock's `bedrock-runtime` endpoint, Claude 4.6 and earlier models might reject the header with a 400 error. Thinking titles are eligible for zero data retention, with restrictions that apply to Covered Models.